**Q: With the CoCounsel Legal plugin for Claude, my understanding is that its research skill is meant for cases where I ask for legal research directly or name the product. Correct?**

Yes, those are among the triggers it names. The CoCounsel Legal plugin includes a skill called `cocounsel-legal:deep-research`, and the skill's description tells Claude when to use it. That description says to use the skill whenever a user specifically requests legal research or Westlaw Deep Research, or asks for CoCounsel Legal support. A request for legal research therefore matches the description even without the words "CoCounsel" or "Westlaw", and so does a request that names Westlaw Deep Research or CoCounsel Legal. The skill appears under "What's included" on the plugin's Claude marketplace listing.